**Eight checks before deploying a Zoom Video SDK app on Windows**

Eight checks precede deployment of a Zoom Video SDK app on Windows. For audio, `audioOption.connect = false` is set and audio starts in `onSessionJoin`. Video is subscribed only after `onUserJoin` or `onUserVideoStatusChanged`. On app close, `LeaveSession` runs before `Cleanup`. The five other checks concern memory, threading, disposal, frame rate and error handling. Together they form the Production Checklist in the Zoom plugin's UI Integration Guide for the Zoom Video SDK on Windows.